**Q: There's a solid eval in our repo, built around the nightly extraction job. Doesn't that make the whole project "evaluated", so I can move our live chat path to a cheaper Claude model?**

It does not. An eval only validates the traffic class it covers, meaning the particular workload it exercises. Yours covers nightly extraction, so it can validate tradeoffs on that job and nothing else. The live chat path is a different workload, and for Claude API cost optimization it is treated as having no eval. Tradeoff levers there (model choice, effort, budgets, multi-model architectures) stay marked "needs an eval before applying" until an eval covers that path. Free wins such as prompt caching remain safe to propose.